**Q: I'm new to the Zoom Video SDK for Web. What do I have to subscribe to so that other people's cameras show up correctly?**

Four events. The Video SDK Web reference in the partner-built Zoom plugin, in the anthropics/knowledge-work-plugins repository, says an app must listen to them to render participant videos properly, because the SDK is event-driven. You register each one with `client.on(...)`, where `client` is the object created by `ZoomVideo.createClient()`:

- `peer-video-state-change` fires when another participant's video state changes.
- `user-added` fires when a new participant joins.
- `user-removed` fires when a participant leaves.
- `user-updated` fires on participant state updates, such as mute or video.

Your handlers for these events attach or detach videos and re-check the participant list.